The server API key of a self-hosted Claude Managed Agents server counts as an administrator, so a pause made with it is an administrator's pause. With the built-in roles, only an administrator can lift such a pause. Ownership can also shift: when an administrator pauses an agent that a non-administrator paused earlier, the pause belongs to the administrator from then on.